**Installed code-modernization, no progress pane. What's missing?**

Check how Claude Code was started. The live progress pane of the code-modernization plugin is built on Claude Code's function hooks, an early-access feature that is off by default. Turn the hooks on with an environment flag when you launch Claude Code:

```sh
CLAUDE_CODE_ENABLE_FUNCTION_HOOKS=1 claude
```

Without the flag the pane never loads. Nothing else depends on it: the plugin's commands, agents and workflows behave the same whether the flag is set or not, so a run without the pane does the same modernization work as a run with it.